**Handling only one message without asyncio cleanup problems (Python Agent SDK)**

Sometimes a program using the Python Agent SDK needs just one message from a response and has no use for the rest. The safe pattern is to record the find in a flag variable and allow the loop to run to its natural end. Jumping out early risks asyncio cleanup issues, which is why `break` should be avoided when iterating over `ClaudeSDKClient` messages, for instance with `receive_response()`.

```python
# Inside an async with ClaudeSDKClient() as client: block
first = None
async for message in client.receive_response():
    if first is None:
        first = message  # remember it; do not break
print(first)
```